**Worked example: scoring a basic science project**

This example applies Phase 3 of the Optimization Function Selection skill, from the bio-research plugin in Anthropic's anthropics/knowledge-work-plugins repository, to one of the skill's own cases, the ribosome stalling complex.

**Select the framework.** The goal is fundamental knowledge (goal A), which the skill maps to Basic Science. Enabling experiments (B) would map to Technology Development, and solving a practical problem (C) would map to Invention.

**State it and define the axes.** The scientist says, "This project should be evaluated as basic science." One axis measures how much was learned, and the other measures how general or fundamental the object of study is.

**Work through the key questions.** Basic Science asks how many systems or organisms the finding applies to, whether it updates understanding of a fundamental process, whether textbooks will need to be rewritten, and what new questions it opens.

**Score each axis Low, Medium or High, with reasoning.** The skill rates the ribosome stalling complex high on generality, because translation is a universal and fundamental process, and medium on learning.

**Run the threshold check.** A project should score at least medium-high on one axis, and low-medium on both indicates a problem. High generality clears the bar, since the framework holds that a high score on either axis yields substantial impact and both are not needed.

The Oxytricha germ-line nucleus passes by the other route, with medium generality and high learning. Its genomic acrobatics may not be shared by other organisms, but the mapping was elegant and informative, and genome-editing tools are a possible bonus. RNA interference and biomolecular condensates score high on both axes. The skill calls these landmarks rare and says not to expect every project to match them.